An identity engineer at a hospital supply company has single sign-on connected to Okta, and staff can use it if they like. His manager asks whether they are ready to bring all company-email Claude accounts into the organization.

They are not ready yet. Domain claiming in Claude Enterprise, the step that routes everyone on a domain into the organization, requires four things to be true before it is turned on:

- The domain is verified, which proves the company owns it.
- Organization creation on that domain is restricted.
- Single sign-on is enforced. Having it configured but optional does not count.
- Provisioning, either JIT or SCIM, is live.

In his case the gap is enforcement, so he enforces SSO, confirms the other three items, and only then reports that the claim can go ahead. These conditions ensure everyone has a way in once their account moves.